**The `roadmap-management` skill**

`roadmap-management` is one of seven skills in Anthropic's Product Management plugin, which lives in the anthropics/knowledge-work-plugins GitHub repository. The skill covers three topics: prioritization frameworks, roadmap formats, and dependency mapping. The prioritization frameworks named for it are RICE and MoSCoW. The same plugin offers the `/roadmap-update` slash command for creating, updating, or reprioritizing a roadmap.